Everything in a car-wash chain's deployment scripts is passed as an environment variable. When the developer wants the membership tool server to receive a token from the agents that call it, he searches for the matching variable and finds none.

In self-hosted Claude Managed Agents, the receivers that can get an agent token are listed in `agent_identity.direct.audiences`, a file-only setting. It has no environment variable and no default, so it goes in the YAML settings file: `compose.config.yaml` for Docker Compose, or the `server.config` value of the server Helm chart on Kubernetes.

Each entry has two fields. `audience` is a URL for the receiver, and `urls` holds the URL prefixes of that receiver's MCP servers. He writes one entry for the membership service. Adding it turns agent identity on, so the server also needs `agent_identity.issuer` and exactly one of `key_file`, `key_secret`, or `kms_key`.